**Memory stores depend on prepared workers**

Memory stores are kept in sync by your workers when Claude Managed Agents runs on a self-hosted server. Workers are what you deploy for a `self_hosted` environment, where they poll for work. The preparation they need isn't new: it's the same as for memory stores in self-hosted sandboxes. Since a self-hosted server starts empty, memory stores from the hosted service also have to be created again.